**Q: I'm building a custom meeting view with the Zoom Windows Meeting SDK. How can my app tell whether a tile is showing someone's video or just their picture or name?**

Implement `onRenderDataTypeChanged` in your `ICustomizedVideoContainerEvent` listener, one of the interfaces required in Custom UI mode. It fires when a video render element's data type changes and passes you the element along with a `VideoRenderDataType`:

```cpp
void onRenderDataTypeChanged(IVideoRenderElement* pElement, VideoRenderDataType dataType) override;
```

The Virtual Method Implementation Guide in the partner-built Zoom plugin for Claude, written for SDK v6.7.2.26830, lists three values for `VideoRenderDataType`:

- `VideoRenderData_Video` for video
- `VideoRenderData_Avatar` for an avatar
- `VideoRenderData_ScreenName` for a screen name

Check `dataType` against those three values to learn what the element given by `pElement` has changed to.